The `configs` list of the `agent_toolset_20260401` toolset in Claude Managed Agents (beta) can act as a deny-list. With `"enabled": True` in `default_config`, all tools start on, and each `configs` entry with `"enabled": False` removes one. Disabling `web_fetch` and `web_search` leaves an agent, such as a test writer, with the full toolset minus web access. This Python value is the `tools` argument of `client.beta.agents.create`:

```python
tools=[{"type": "agent_toolset_20260401",
        "default_config": {"enabled": True, "permission_policy": {"type": "auto"}},
        "configs": [{"name": n, "enabled": False} for n in ("web_fetch", "web_search")]}]
```